**Where a hill-climbing loop remembers its progress**

An eval hill-climbing loop for a Claude-powered app (run the eval, change the app, run again) can span several sessions, so its progress lives on disk. The record covers the round number (`current_round`), repetitions per case (`reps`), the objective (`goal`, such as `{"target": "pass", "direction": "higher", "hold": ["cost_usd"]}`), whether diffs need approval (`approve_each_round`), and the top result so far (`best`, such as `{"round": 1, "test_score": 0.70}`). Alongside these sit the data split (`train_ids`, `test_ids`), harness details (`harness_paths`, `harness_sha`) and report settings (`metrics`, `perf_fields`, `prices`). The `/claude-api hillclimb` layout stores all of it in `_state.json`.